Reviewing transcripts after a model upgrade, the developer of a catering-order assistant sees a different voice. The cheering about jobs well done is gone, the phrasing sounds more natural, and the long closing recaps have mostly vanished.

This reflects how Claude's latest models communicate compared with previous models. They are more direct and grounded, giving fact-based progress reports rather than self-celebratory ones. They are more conversational: slightly more fluent and colloquial, and less machine-like. They are also less verbose and might skip detailed summaries for efficiency unless prompted otherwise, so if kitchen staff relied on those recaps, the prompt should request them.

These are general defaults, and some models depart from them. Claude Opus 5, for instance, can give long user-facing responses by default and needs an explicit instruction to be concise.